**Getting rid of a custom connector you added to Claude**

When you no longer want Claude linked to a remote Model Context Protocol (MCP) server that you added as your own custom connector, start from your connectors and find the part headed "Connectors." Pick the connector there and open its three-dot menu. Claude shows prompts to complete the process after you select the menu item named "Remove."